**Change the request instead of repeating it**

One failure on very large local sessions calls for a different request rather than another attempt. For a newest-first read (`order=desc`) through the Compliance API, available to Claude Enterprise organizations, the remedy is to drop both `order` and `page`, start at the oldest messages, and set the client's request timeout to no less than 5 minutes. The failed request itself should not be resent. This failure is the messages endpoint's 400 stating that the page is too large to read.